**Q: New to Claude Cowork. What should I do first?**

Pick one real task this week, hand it to Claude Cowork, and look at what comes back. That is the starting advice in Anthropic's Claude Cowork product guide, which asks for a single task drawn from your actual work. The guide adds that the habits it teaches "compound from there," meaning that they build on that first handoff. If you need setup help before you begin, the guide points to a step-by-step resource called "Get started with Claude Cowork," which covers how to switch into Claude Cowork and assign tasks.